**Claude Science spend in a chat**

Claude Science spend begins partway through a reply: once Claude uses one of the Claude Science plugin's tools or skills in a chat, the rest of that reply is counted as Claude Science spend. Two kinds of plugin use are excepted and count as Chat or Cowork spend instead. The first is use in organizations with restrictions such as HIPAA or customer-managed encryption keys. The second is use before December 18, 2026.